**Legacy `budget_tokens` thinking configuration on Claude Sonnet 5.5**

`thinking={"type": "enabled", "budget_tokens": N}` is the older way to turn on Claude's extended thinking with a manual token budget. Claude Sonnet 5.5 does not accept this form, and a Messages API request that sends it returns a 400 error. The replacement is adaptive thinking, in which the model decides how much to think, combined with an effort level that steers how hard it thinks. In the Python SDK:

```python
# Returns a 400 error on claude-sonnet-5-5
thinking={"type": "enabled", "budget_tokens": 1024}

# Accepted on claude-sonnet-5-5
thinking={"type": "adaptive"}, output_config={"effort": "high"}
```